**Can I leave `tunnel_domain` blank?**

*It looks redundant to me. What breaks in the MCP tunnel proxy if I skip it?*

That depends on how you write the keys in `routes`, the map from hostname to upstream MCP server. `tunnel_domain` holds the base domain assigned to your tunnel. With it set, the proxy strips that suffix from incoming hostnames during lookup, which lets you write short keys:

```yaml
tunnel_domain: <tunnel-domain>
routes:
  wiki: http://10.0.0.12:8080
```

Leave it empty and there is nothing to strip, so every key has to be the exact full hostname, `wiki.<tunnel-domain>` in this example. Bare subdomain keys like `wiki` make the field required. MCP tunnels on Claude Platform are in research preview.